An application marks a `run_tests` call as still running, and Claude's response asks for a different custom tool. No special handling is needed for that new call: the application runs it and returns its result in the normal way. As for the tests, their outcome rides along in whichever message the application sends next after they complete. On the Claude Messages API, this is one of the forms a response can take under async tools, occurring when Claude has other work and so skips the `wait` tool.